# Decision Guide: Where to Configure Box for Claude Desktop

Claude Desktop deployed on third-party inference can work with an organization's Box content through Box's remote MCP server, `https://mcp.box.com`. The server needs an OAuth client created by a Box admin, and Box's token endpoint needs that client's secret. How the secret reaches each device depends on how you manage Claude Desktop's configuration.

## You use the Enterprise Admin Console

Plan on a client secret helper script, a small program on each device that supplies the secret. The console stores client secrets only for Google Desktop-app clients, so a Box entry points to the script instead of holding the value.

To create the entry, open claude.ai → **Organization settings**, which is the Enterprise Admin Console. Under **Desktop 3P**, choose the **Connectors** page. In **Managed MCP servers**, click **Add → Blank**, complete the fields, and finish with **Save changes**.

## You use MDM or a bootstrap server

When configuration comes from MDM or a bootstrap server instead of the console, the equivalent Box entry can include the secret inline, in `oauth.clientSecret`:

```json
{
  "name": "Box",
  "transport": "http",
  "url": "https://mcp.box.com",
  "oauth": {
    "clientId": "YOUR_BOX_CLIENT_ID",
    "clientSecret": "YOUR_BOX_CLIENT_SECRET",
    "authorizationServer": ["https://api.box.com"]
  }
}
```

The transport is written as `http` in this JSON, and `authorizationServer` is an array containing `https://api.box.com`.

## Summary

| Configuration managed through | Box client secret comes from |
| - | - |
| Enterprise Admin Console | Helper script on each device |
| MDM or bootstrap server | Can be inline in the entry |